**I know one message can't hold two results for the same async call. My workaround is appending two `user` messages back to back. Fine?**

That doesn't work, because the Claude API merges consecutive `user` messages. Your two messages become one, and the two `tool_result` blocks for the same `tool_use_id` still have nothing separating them.

The rule for async tools has two parts. Each call gets one result per `user` message, and two results for one call need a response from Claude between them. So after you send a result for a call, such as the first one with `"status": "running"`, get Claude's response before you send the next. Results for different calls can share a message, one for each call.